**The phrase "qualified prospects I'd realistically need"**

"Qualified prospects I'd realistically need" is the wording that surfaces the 3-to-1 prospect math when a user asks Claude in the Claude app for a gift pyramid, the tiered breakdown of a fundraising campaign's donations. The 3-to-1 figure means three qualified prospects for each gift. A plainer request, "show me a gift pyramid," tends to produce only the tiers, without the pipeline reality check.